The Scientific Problem Selection skill is added by an individual Claude user in Claude.ai through a file upload. The user first downloads the ZIP file for the scientific-problem-selection skill. Next, the user opens skills in Claude and selects Add, chooses the upload option, and selects the skill zip file. If skills or Add is missing, "Code execution" in Settings needs to be on, and Team or Enterprise users contact their team admin.